**What argument the Zoom surface-planning skill expects**

A product idea, an app type or an integration goal is the input hinted at for the Zoom plugin skill that picks a Zoom surface to build on. The metadata header (frontmatter) of its `SKILL.md` spells out that hint next to a setting of `false` for `user-invocable`:

```yaml
name: plan-zoom-product
argument-hint: "<product idea, app type, or integration goal>"
user-invocable: false
```

Although that flag is `false`, the body of the file still shows a slash-style usage line, `/plan-zoom-product $ARGUMENTS`. The skill is `plan-zoom-product`, in the partner-built Zoom plugin for Claude.